# Decision guide: which Compliance API activity type answers the question?

The Claude Compliance API endpoint `GET /v1/compliance/activities` accepts an `activity_types[]` filter, which cannot be combined with `exclude_activity_types[]`. Choose the filter values from the question being asked.

**"Which workspaces has this service account joined or left, and when did its role there change?"** Request all three membership types: `platform_service_account_workspace_member_added`, `platform_service_account_workspace_member_removed` and `platform_service_account_workspace_member_updated`. Because each one includes both `service_account_id` and `workspace_id`, the results can be sorted by account or by workspace.

**"What kind of request-signing key was registered for the organization?"** Use `platform_signing_key_created`. Its `key_backing_type` distinguishes `IN_MEMORY` keys from `CLOUD_KMS` keys, and `algorithm` holds a value such as `ecdsa-p256-sha256`. The key itself is identified by `signing_key_id`. Note that `status` reports the status the key started with, either `ACTIVE` or `PENDING`.

**"Which version of a skill had its content downloaded?"** Use `platform_skill_version_content_downloaded`. It covers downloads made through the Skills API, and the `skill_id` and `version` fields identify the skill (by tagged ID) and the version involved.

**"Who is alerted about spend limits after the latest change?"** Use `platform_spend_limit_alert_emails_updated`, which records an update to an organization's spend limit alert email addresses and role targets. The addresses after the update are in `alert_emails`, and the roles are in `alerted_roles`. Both are arrays of strings, and both are optional and nullable.

Every one of these activity types also has an `actor` field and an optional `created_at` timestamp string.